**Q: I've negotiated a lot of data processing agreements, and my posture flips depending on who's across the table. I'm assuming the DPA review in Claude for Legal's privacy plugin pushes for different things on customer paper than on vendor paper. Is that right?**

Yes, that's how it is designed. The `dpa-review` skill in the `privacy-legal` plugin of Anthropic's claude-for-legal repository has a separate aim for each direction of a data processing agreement (DPA). When the agreement is a customer DPA, the skill defends operational flexibility. When it is a vendor DPA, the skill protects data. Both aims live in that one skill, and the direction is either auto-detected or asked about. A lawyer still reviews and verifies the proposed redlines, since they are drafts.